# Rich text objects in the Notion API

Most text in Notion is stored as an array of rich-text objects. The `notion-api` skill's reference, part of the notion plugin in `anthropics/claude-tag-plugins`, names block content, page and database titles, and `rich_text` properties as examples. Each object has a `type`, a payload under a key with the same name as the type, optional `annotations`, `plain_text` and `href`.

```json
{
  "type": "text",
  "text": {"content": "Bold link", "link": {"url": "https://example.com"}},
  "annotations": {"bold": true, "italic": false, "strikethrough": false, "underline": false, "code": false, "color": "default"},
  "plain_text": "Bold link",
  "href": "https://example.com"
}
```

Three types exist. The common one is `text`. A `mention` refers to a user, page, database, date or link-preview. An `equation` carries a payload such as `{"expression": "e=mc^2"}`. The `color` annotation takes `default`, `gray`, `brown`, `orange`, `yellow`, `green`, `blue`, `purple`, `pink` or `red`, and each with a `_background` suffix.

Writing needs far less than the full object. The minimal form is `[{"text": {"content": "..."}}]`, since `type` falls back to `text` and annotations start off. On reading, `plain_text` serves for display, and `.text.content` with `.annotations` is used when structure matters.

Four limits apply. Each `text.content` holds at most 2000 characters, as does each `text.link.url`. Each `equation.expression` holds at most 1000, and one `rich_text` array is capped at 100 items.

Creating a comment also involves a `rich_text` field. `POST /comments` takes `{parent:{page_id}, rich_text}` to comment on a page or `{discussion_id, rich_text}` to reply to a thread, and it requires the "comment" capability. Existing comments on a block are listed with `GET /comments`, where `block_id` is required.